**How do I see which hooks Claude Code has configured? And do I need to restart after editing my settings?**

Type `/hooks` at the Claude Code prompt. The command lets you browse your configured hooks, the actions Claude Code runs at set points in its lifecycle, grouped by event. A hook that you added under `Notification`, for instance, is listed under that event name.

A restart normally isn't needed. If you edit a settings file such as `~/.claude/settings.json` or `.claude/settings.json` directly while Claude Code is running, the file watcher normally picks up the hook changes automatically. Running `/hooks` after the edit lets you check that the new hook appears in the list.